The clinical-trial-protocol skill in anthropics/healthcare opens Section 6.2 with general principles whenever a study drug requires dose modifications. Claude is told to cover five points: when to hold the intervention (typically for Grade 3-4 toxicities), a specified maximum hold duration, with "Hold up to 4 weeks for toxicity resolution" as the example, the number of dose reduction levels allowed, a re-escalation policy saying whether the dose can rise again after a reduction (typically no), and the criteria that require permanent discontinuation.